**Q: My metrics tool doesn't show OpenTelemetry resource attributes anywhere I can find. How do I see which machine Claude Code's metrics came from?**

With `OTEL_RESOURCE_INCLUDE_HOST=1` on Claude Code v2.1.326 or later, `host.name` and `host.id` live in the resource block and not on metric datapoints, so some backends hide them. Where to look depends on your exporter.

If you use the `prometheus` exporter, inspect the `target_info` metric, which carries the values in its `host_name` and `host_id` labels. With other setups, you have two options. You can read the attributes from the resource block of events and traces, or you can declare the host name yourself in `OTEL_RESOURCE_ATTRIBUTES`. Keys in that variable reach metric datapoints by default, because `OTEL_METRICS_INCLUDE_RESOURCE_ATTRIBUTES` is `true` unless you change it.